While tidying a script that drives lab equipment, a research engineer's colleague deleted a few lines that put a setting back after a failed run. The new lines looked fine in review, and nobody studied the deleted ones. She asks how a review could be pointed at what disappeared.

The pull request review crew in anthropics/claude-quickstarts, a set of Claude agents that review pull requests, covers this in its prompt file `prompts/again.md`. For each changed function or branch, the agent is told to:

```
read what the change removed (comments, checks, clean-up or restore steps) and test whether the new code still keeps each of those promises, every except and fallback branch included
```

The prompt treats removed comments, checks, clean-up steps and restore steps as promises that the old code made. The agent has to test each one against the new code, and error-handling `except` branches and fallback branches are explicitly in scope.